DXC's workers' compensation Smart App, a single-job agent running on Claude, was 80% right on the first pass, according to Anthropic's DXC customer story. The app calculates pre-injury average weekly earnings, which determines what an injured worker receives while recovering. Claims experts took the remaining 20% of decision-making, and the story reports that their review further trained the model.